**`instructions` and what the summarizer reads**

`instructions`, a parameter of server-side compaction in the Claude API, carries a summarization prompt written by the developer. It has a side effect on models with preserved thinking, for example Claude Mythos 5.2 or Claude Haiku 5.5: threshold compaction that is given custom `instructions` summarizes without the earlier thinking. On-demand compaction (beta `compact-2026-09-04`) behaves differently, because its summarizer always reads the earlier thinking.